When a person types the tag `@Claude` in a connected chat surface, an agent answers, and remote Claude Code sessions stand behind that agent. That description comes from the README of claude-tag-troubleshoot, a Claude Code plugin in Anthropic's GitHub repository anthropics/claude-tag-plugins. The agent goes by the same name as the tag that summons it: @Claude.